**Q: Why does Claude Desktop ask permission when Claude opens a docs site but never for my localhost app?**

Local dev servers and project files need no approval in the Code tab's Browser pane, while external sites do. In any permission mode other than Auto and Bypass permissions, a permission card appears before Claude uses an external site you haven't approved. The card has a **Deny** option and up to two of three allow options: **Allow once**, **Allow for this session**, and **Always allow**.

Approval is per site, so allowing one doesn't cover the next. Financial, high-risk, and internal company sites might prompt you even in Auto and Bypass permissions modes.